**What a review case tells you, field by field**

Who sent the flagged messages, why they were flagged and what Anthropic did are all answered inside one entry of the `data` array from the Claude API's beta List Review Cases endpoint. The sender is in `organization_id` and `workspace_id`, the reasons are in `policy_categories`, and the messages are in `transcripts`. Recorded actions are in `enforcement_actions`, which replaces the deprecated `enforcement_action` that is still returned. Timing is in `created_at` and `updated_at`, `status` shows open or closed, and `id` identifies the case. The `type` field names the object: `"compliance_review_case"`.